While browsing other people's Claude Code configurations, a data analyst finds one he likes but cannot tell why its author set things up that way. If the configuration comes from the `claude-code/settings/` directory of the GitHub repository anthropics/claude-code-playground, the explanation is in the same folder.

That directory is organized as one folder per `settings.json` example, and each folder contains a README explaining the choices made. The READMEs are based on `_template/README.md`, the template that every entry under `claude-code/` follows, along with the pre-flight checklist in `_template/PREFLIGHT.md`. The analyst opens the example's folder and reads its README next to the `settings.json` file or fragment. The examples are personal setups shared as-is, not recommendations, so the README records one person's reasoning, which he can compare with his own needs.